A backend developer facing a stubborn concurrency bug wants Claude Code, Anthropic's agentic coding tool for the terminal, to put its strongest effort into the problem. Claude Code version 2.1.154 introduced Claude Opus 4.8, which defaulted to high effort. For the hardest tasks, the release pointed to a higher level:

```
/effort xhigh
```

If she opens the `/effort` slider instead, the labels look different from earlier versions. Version 2.1.154 renamed them from "Speed"/"Intelligence" to "Faster"/"Smarter" for clarity.

Her team also maintains a service built on Opus 4.7 and wants to move it forward. The same release added Claude Opus 4.8 support and 4.7 → 4.8 migration guidance to the `/claude-api` skill, so that guidance is available from inside Claude Code.